**Q: Where did `browser_dom_script.js` in the claude-quickstarts browser-use-demo come from?**

It was adapted from Microsoft Playwright. The file `browser_use_demo/browser_tool_utils/browser_dom_script.js` in the anthropics/claude-quickstarts repository has a logged modification date of 9/23/25, and its original is Playwright's `packages/injected/src/ariaSnapshot.ts`, found at https://github.com/microsoft/playwright/blob/main/packages/injected/src/ariaSnapshot.ts.

The adaptation took Playwright's accessibility tree generation and fitted it for use with the browser tools API. The script extracts the accessibility tree with three features: it tracks element references, it filters by visibility, and it formats its output as YAML. The browser-use-demo's CHANGELOG.md records this as one of its modifications to Playwright-derived code.